**My parser crashed on `archived_at` after creating a Workspace with the Claude API. Isn't it a timestamp like `created_at`?**

Only sometimes. In the `BetaWorkspace` object that Create Workspace (`POST /v1/organizations/workspaces`) returns, the two fields share a format but differ in whether they can be empty.

`created_at` is always a string: an RFC 3339 datetime that records when the Workspace was created. `archived_at` is typed as a string or null. It holds an RFC 3339 datetime marking when the Workspace was archived, and it is `null` if the Workspace is not archived. Have your code test for `null` before parsing `archived_at` as a date, and read a `null` there as meaning the Workspace hasn't been archived.